**Q: First morning back. Fastest way to catch up using my Claude channel in Slack?**

Send one message in your own Claude Tag channel, the one that covered for you while you were out:

```text
@Claude I'm back. Turn this channel's scheduled posts back on, and post one list of what needs me first, in priority order, built from what happened here while I was away.
```

It does two jobs. The channel's paused routines, such as a weekly digest or follow-up sweep, get switched back on. Claude also replies with a single list of everything that happened in that channel during your absence, sorted so that the items needing your attention soonest come first. The list is built from activity in that channel.